The `id` field of a Claude API memory object (beta) is the memory's unique identifier, a value of the form `mem_...`. It stays the same when the memory's `path` changes, so a memory that moves to a new location in its memory store keeps its ID. Retrieve, update and delete operations on a memory all take this ID.